A PHP storefront for handmade ceramics and a C# warehouse service share one self-hosted Claude Managed Agents server. Both developers create environment variable credentials, which let an agent's commands call a service while the sandbox holds a placeholder. They compare code and find that the field names don't match.

Neither has made a mistake, because the spelling depends on the SDK language:

| JSON name | Java, PHP | C#, Go |
|---|---|---|
| `networking` | `networking` | `Networking` |
| `allowed_hosts` | `allowedHosts` | `AllowedHosts` |
| `injection_location` | `injectionLocation` | `InjectionLocation` |

The server's rules are identical in each language. The networking type must be `limited`, every allowed host must be on the server's `egress.allowed_hostnames` list, and the injection location is required and must be `{"header": true}` in JSON. A request that breaks a rule gets a `400` error naming the field.